**Q: I'd like Claude to write a mod for me. Is there a skill I have to install first so it knows how?**

Claude Code includes one. A built-in mod called `cc-plugin-plugin-authoring` gives Claude the `plugin-authoring` skill for writing mods, which are plugins of JavaScript or TypeScript event handlers that change how Claude Code looks and behaves. Describe what you want in a Claude Code session, and Claude writes the mod.

This built-in is on unless Anthropic has turned installed mods off remotely. To check for it, run `/plugin` and search the **Built-in** tab for `cc-plugin-plugin-authoring` (use the **Installed** tab before v2.1.333). If you don't want the skill, disable it in `/plugin`.